Usage credits are a prerequisite of the Spend Limits API for some Claude Enterprise plans and not for others. A Claude Enterprise plan is always required. On a usage-based Enterprise plan, nothing needs to be set up for usage credits. On a seat-based Enterprise plan, they must be turned on in claude.ai Organization settings, where the toggle reads either "Turn on usage credits" or "Enable extra usage". Anyone unable to turn it on can ask the primary owner, an organization owner or the Anthropic account team.